A freelance consultant has three requests from a running-shoe client. The client wants a review of its social media profiles, a comparison with rival brands, and a summary of how the spring launch went. She has a Socialinsider account and wonders how much of this work Claude can take on.

According to its listing in the Claude marketplace, the Socialinsider plugin supports all three jobs. The order is two steps. First she pulls live engagement, reach and follower data from her Socialinsider account through the plugin. Then she has Claude work on it: audit profiles for the review, benchmark competitors for the comparison with rivals, and recap campaigns for the launch summary. The plugin's analytics span Instagram, Facebook, TikTok, YouTube, LinkedIn and X, so those are the platforms her reports can draw on.